**Q: I learned never to touch effort mid-session in Claude Code because it always wipes the prompt cache. Still true on Opus 5.5 with my Claude subscription?**

Not for that setup. On Fable 5.1 and later, Opus 5.5 and later, Sonnet 5.5 and later, and Haiku 5.5, an effort level change leaves the cache intact by default when you sign in with an API key or a Claude subscription. Claude Code applies the new level without asking you to confirm.

Two conditions remove the benefit. If you have set `CLAUDE_CODE_DISABLE_EXPERIMENTAL_BETAS`, or your organization has a HIPAA configuration, the request after the change gets no cache hits. Your old rule still holds on most other models, where changing effort rereads the whole conversation uncached.